Each time a user request reaches an application built on Claude Managed Agents, the code reads a previously stored ID and starts a new stateful interaction with it. The ID may live in a config file, an environment variable or a database row. It was written there once, during setup, when `agents.create()` made the agent (the persisted configuration of model, prompt and tools). The recurring runtime call has this schematic shape:

```
sessions.create(
  agent={type:..., id: ID}
)
```

Only `sessions.create()` repeats, with the stored `agent_id` as `ID`.